A graduate student has one free evening to try running agent sessions on his own workstation and wants every tool installed before he begins. The OpenShell demo in `anthropics/claude-quickstarts`, which runs Claude Managed Agents sessions in policy-governed sandboxes, has five prerequisites. It needs Docker 28 or later, `jq` 1.6 or later, and the `ant` CLI at version 2.0 or later. It also needs authentication, either a one-time login or `ANTHROPIC_API_KEY` exported in the shell. The last item is NVIDIA OpenShell itself, the runtime that confines each sandbox. The CLI and the login take two commands:

```sh
brew install anthropics/tap/ant
ant auth login
```

He will use `jq` later to pull the agent and environment IDs out of `claude-lock.json` when he creates a session.